Robert administers developer tools for an engineering organization of several hundred people. The platform team has assembled a recommended set of Claude Code plugins, but adoption depends on each person reading an announcement and running a command, and Robert wants the whole organization covered.

The set is published as a bundle, a plugin such as `backend-standard` whose manifest holds a `name` and a `dependencies` array naming the plugins in the set. To deploy a bundle to everyone in an organization, an administrator adds it to `enabledPlugins` in Claude Code's managed settings. Robert therefore lists the bundle there. The contents of the set stay with the platform team, which adds a plugin later by publishing a new version of the bundle with the extra dependency.